**The "I'm back" catch-up prompt for Claude Tag**

The catch-up prompt is a Slack message for your first morning back, posted in your own Claude Tag channel, the one you set up for you and Claude. It asks Claude to resume the scheduled posts you paused and to brief you:

```text
@Claude I'm back. Turn this channel's scheduled posts back on, and post one list of what needs me first, in priority order, built from what happened here while I was away.
```

Claude replies with one list of everything that happened in that channel during your absence, with the items that need your attention first at the top.